**Two questions asked of every replayed `thinking` block**

Before earlier reasoning can be reused on a preserved-thinking Claude model such as Sonnet 5.5, two questions get answered. Can the current model read this block in the first place? Does the conversation in this request agree with the one the block was produced in? The first belongs to the model check. The second is the preserved-thinking match, in which the Claude API derives the record of `system`, `tools` and prior messages from what the client submitted and compares it against the `signature` on the `thinking` block.